**How do I make it obvious to Claude which part of my template is the user's text and which part is my directions?**

Give each kind of content its own XML tag. On current Claude models (Claude 4.6 and later models, and Claude Haiku 4.5), XML tags help Claude parse complex prompts unambiguously, especially when instructions, context, examples, and variable inputs appear together. Wrapping each type separately, with tags such as `<instructions>`, `<context>`, and `<input>`, reduces misinterpretation.

```xml
<instructions>Translate the input into French.</instructions>
<context>The text is a caption for a travel photo.</context>
<input>{{USER_TEXT}}</input>
```

Here `{{USER_TEXT}}` is a placeholder that your code fills in, so the variable text always lands inside `<input>`, apart from your directions.